**Writing a recovery runbook for self-hosted Claude Managed Agents on Kubernetes. After restoring the database, can I simply generate a fresh encryption key?**

No, a restored database needs the key that the server used to encrypt the credentials it stores. Your runbook should point to a copy kept outside the cluster.

The key is created during install and stored as `CMA_STORE__CREDENTIALS_ENCRYPTION_KEY` in the Secret `cma-server-keys`, beside `CMA_SERVER__API_KEY`:

```bash
ENCRYPTION_KEY=$(openssl rand -base64 32)
kubectl -n cma-server create secret generic cma-server-keys --from-env-file=/dev/stdin <<EOF
CMA_SERVER__API_KEY=$(openssl rand -hex 32)
CMA_STORE__CREDENTIALS_ENCRYPTION_KEY=$ENCRYPTION_KEY
EOF
```

Add an install step right after that one: print the key with `echo "$ENCRYPTION_KEY"` and save the value somewhere outside the cluster.